qpdf is a command-line tool that the research-agent `pdf` skill (anthropics/claude-agent-sdk-demos) uses to merge and split PDFs. A merge begins with `--empty --pages`, lists the input files, and names the output after `--`. A split names the input first, follows it with `--pages .` and a range such as `1-5`, and again puts the output file after `--`.

```bash
# Merge PDFs
qpdf --empty --pages file1.pdf file2.pdf -- merged.pdf

# Split pages
qpdf input.pdf --pages . 1-5 -- pages1-5.pdf
qpdf input.pdf --pages . 6-10 -- pages6-10.pdf
```